A robotics lab has an agent that runs simulation scripts on the lab's own machines. A run appears to hang on one tool call, and meanwhile a disk is filling with saved inputs and results from past calls. The developer wonders what is holding up the run and who cleans the disk.

Both answers follow from using Claude Managed Agents (beta) with a self-hosted sandbox, where the sandbox runs on the lab's own infrastructure. In that setup, an `agent.tool_use` event can be waiting for the lab's sandbox to return the tool's result. The developer should check whether the sandbox has sent back a result for that call.

The disk is the lab's responsibility. Copies of tool inputs and outputs on your own infrastructure are yours to retain or delete, so the lab decides how long they stay.